Summing Claude tokens for every known API key at a board-game rules assistant gives a smaller number than the organization's total. The developer suspects a forgotten key somewhere. Meanwhile, a designer has been testing rule explanations interactively in the Claude Console.

That testing explains the gap. API usage from playground in the Claude Console, and from the legacy Anthropic Workbench that came before it, is not associated with any API key. When `/v1/organizations/usage_report/messages`, the usage endpoint of the legacy Usage and Cost API, is grouped by API key, this usage comes back with `api_key_id` set to `null`.

The reconciliation script should keep the `null` group and include it in the sum instead of discarding it for lacking a key. The endpoint needs Admin API credentials and is supported for Claude Console organizations. The Usage and Cost Analytics API (beta) is the recommendation for new integrations.